Month-end close at a furniture retailer includes one chore nobody likes: someone has to report how much the company's Claude-based product assistant consumed and what it cost. The platform administrator wants a scheduled script to feed those numbers into the finance system and label the report with details of the organization it covers.

Two releases from August 18, 2025, serve that script. Anthropic released the Usage and Cost API, which let administrators programmatically monitor their organization's usage and cost data. The same day, Anthropic added an endpoint to the Admin API for retrieving organization information.

The script calls the Usage and Cost API for the consumption and spending figures, and it calls the Admin API's organization information endpoint for the label. The Usage and Cost API was described as being for administrators, which matches the person who owns this job.